**Ending an async tool call early (Claude API)**

Ending a call early means closing an async tool call, one whose work outlasts its first result, when the application stops work on the conversation. Typical triggers are a user cancelling or the process shutting down. The Claude API never requires a call to end. If the conversation is sent again later, though, the call's latest result still reads `running`, and Claude might wait for a result that never comes. End the call unless the application can still send its real outcome.